# Test plan: regression cases for 5-series code moving to Claude Sonnet 5.6

These cases cover Messages API services now on Claude Sonnet 5.5, Claude Sonnet 5 or Claude Haiku 5.5.

**Preparation.** Generate a list of candidates without modifying anything by giving Claude this command:

```text
/claude-api list what breaks moving to claude-sonnet-5-6. Don’t edit code.
```

The companion command, `/claude-api migrate this project to claude-sonnet-5-6`, has Claude migrate the project.

**Case A: thinking turned off (all three models).** Send a request that disables thinking. Expect a 400 `invalid_request_error`, because Claude Sonnet 5.6 accepts only adaptive thinking, in which the model determines when and how much to think.

**Case B: an edited earlier turn (all three models).** Change an earlier turn, then send thinking blocks back. Expect an error, since such edits fail by default on Claude Sonnet 5.6.

**Case C: forced tool use (Claude Sonnet 5, Claude Haiku 5.5).** Set tool choice to `any` or `tool` and expect an error. For these two models, cases A to C are the three biggest changes.

**Case D: effort left unset (Claude Sonnet 5.5, Claude Sonnet 5).** The default moves from `high` to `medium`, so compare output quality.

**Case E: traffic through the gateway.** Rerun a clean request through any gateway or framework that adapts requests by model ID. A release that doesn't recognize `claude-sonnet-5-6` might send rejected settings and needs upgrading.

**Planning notes.** Claude Sonnet 5.5 services need the fewest steps and keep the same price per token. Input and output prices also match Claude Sonnet 5. Claude Haiku 5.5 services move to a higher price per token.